Each Friday, a regional sales manager faces a pile of her team's spending claims in Navan. Some are fine, some should be turned down, and a few are too vague to decide on. She asks whether Claude can do more than show her the numbers.

The marketplace listing for the Navan plugin says that it can. Beyond querying and analyzing data, the listing describes taking action on expenses and names three actions: approving, rejecting, or requesting more info. Those match her three piles. A clear claim can be approved, an unacceptable one rejected, and a vague one met with a request for more information.

The listing says all of this happens via Claude. The plugin's page is claude.com/marketplace/plugins/navan, where an "Add to Claude" link adds it.